Telling apart what a paid Claude plan covered from what was billed at pay-as-you-go rates is possible because included plan usage and usage credit consumption are displayed distinctly. A subscriber can watch consumption as it happens, check how much usage credits have cost so far this month, and look back at earlier patterns in the usage history. The real-time view is the usage dashboard, found under Settings > Usage.